A backend engineer at a logistics firm expects answers about warehouse relationships to run a few paragraphs, so he is tempted to set a small output limit on his request. He is also unsure which model to call.

The `ask()` function in the Claude Cookbook knowledge graph guide shows both choices. It queries the graph through the Messages API with the Python `anthropic` SDK, using `claude-sonnet-5-5`, and sets `max_tokens=4096`. That value leaves room for adaptive thinking before the answer, so it is not sized for the visible reply alone.

```python
client = anthropic.Anthropic()
SYNTHESIS_MODEL = "claude-sonnet-5-5"

response = client.messages.create(
    model=SYNTHESIS_MODEL,
    max_tokens=4096,  # leaves room for adaptive thinking before the answer
    messages=[{"role": "user", "content": prompt}],
)
```

The `prompt` variable holds either the bare question or the question together with the graph's edges serialized as text.